**"Don't change models": a prompt caching principle**

"Don't change models" is one of the cache-hit principles in Anthropic's article "Agent Harness Design: 3 Patterns for Harnessing Claude's Intelligence." It advises against switching models during a session. The reason given is that prompt caches are model-specific, so a switch breaks them. If a cheaper model is needed, the article recommends using a subagent, which works on a specific task in a fresh context window.